**Q: I keep seeing Modal mentioned alongside Claude. Is that an official integration, and what is it for?**

Modal has a listing in the Claude marketplace on claude.com. It is offered as a connector, an add-on that links Claude to an outside service. With the Modal connector added, Claude can work directly with your own Modal workspace. The listing's tagline pitches Modal as a place to "Train models, build agents, and serve AI applications at scale." You add it from the listing page with the "Add to Claude" button, then sign in and authorize which workspace and environments Claude may use.